**Any gotchas before I add `ghcr.io` to a Claude Tag Bundle as an allowed host?**

One is specific to that host. For some Anthropic and GitHub hosts, `ghcr.io` among them, an allow entry makes Agent Proxy remove an `Authorization` header that Claude sets itself. A tool that relies on Claude supplying that header can fail after you add the entry.

The removal comes on top of what happens for any allow entry: Agent Proxy decrypts requests to the entry's hosts, which breaks client certificates and certificate pinning. An allow entry is a Bundle domain entry with the action `{"type": "allow"}`, added through the Claude Tag API, a beta for Claude Enterprise organizations only.